**Which host goes in Claude Desktop's bootstrap URL for Claude for Government? Is there a separate one for the desktop app?**

There isn't a special desktop hostname. The `bootstrapUrl` setting, which points Claude Desktop at Claude for Government, starts with the domain name your agency already uses to access Claude for Government. Put that domain in front of the fixed path `/gateway-api/user/bootstrap`, giving `https://<claude-for-government-host>/gateway-api/user/bootstrap`, and you have the complete value. If you don't know which domain your agency was given, your Anthropic representative can tell you.